A startup founder made a 12-second ad with Sora 2 through QuickDesign and now wants a second part in which the same person keeps talking in the same voice.

The QuickDesign skill in anthropics/claude-plugins-community says the voice cannot be locked, because Sora 2 Image-to-Video (`sora2-i2v`) creates a fresh voice character on each call. It gives three routes for a follow-up segment. The segment can stand alone with no expectation of continuity, the material can be generated as a single longer Sora call, or the work can switch to Seedance R2V, the reference-to-video model.

Sora 2's durations in QuickDesign are 4, 8 and 12 seconds, so the founder's ad is already at the longest length. For a matching voice across segments, the skill points to Seedance R2V and its `--reference-audio` option.